**Which error strings mean the key is from a different organization?**

I want to flag that case in logs from our Claude Managed Agents `limited` cloud sandboxes.

**Answer:** Match two prefixes, both with status 403, in Managed Agents (beta):

- `The organization that sent this request is not allowed from this sandbox.` comes back on vault or vault credential requests.
- `This credential's organization is not allowed from this sandbox or network.` comes back on memory store, memory, or memory version requests.

Each says the request failed because another organization owns the API key, and the remedy is moving the call out of the sandbox. String matching won't catch every such case: file uploads and downloads can return a 404 that names no cause, so check key ownership there by hand.